An operations engineer runs the setup step unattended overnight, with nobody there to click through prompts, and wonders what happens to the questions meant for a human. A colleague who answered them last time also wants her warning about a frozen branch kept word for word. The `modernize-preflight` command in Anthropic's code-modernization plugin handles both cases. It tells Claude to write each of its five Check 0 questions (scope, local build and test, bespoke build infrastructure, prior attempts, and off-limits code) in a section of `PREFLIGHT.md` called **Answers**, with the person's answer verbatim under it, never paraphrasing away a caveat.

When a question has no answer, because the pop-up tool is unavailable as in a headless run or because the person skips it, Claude writes **an open item the human must fill in** under it. All five questions always appear.